**What auto-approves under OpenShell's `auto` mode**

In NVIDIA OpenShell's `auto` approval mode, a policy proposal auto-approves when the gateway's prover raises none of its four findings. The OpenShell v0.1.2 policy advisor guide gives as an example L7 (application-layer) rules against hosts with no credential in scope, such as public-content fetches from CDNs, schema URLs and public API discovery. If a proposal escalates, the guide notes that a public-content GET often needs no credentialed binary, so switching host or removing the credential dependency clears the finding. Credentialed mutations are supposed to escalate: the agent proposes the narrow rule and waits for review.